**Fragile operation in a Skill: how do I stop Claude improvising?**

*Database migration. Must run one way only. How should the Agent Skill phrase it?*

Write a low-freedom instruction: a specific script with few or no parameters. This level is meant for operations that are fragile and error-prone, cases where consistency is critical, and tasks that must follow a specific sequence.

````markdown
## Database migration

Run exactly this script:

```bash
python scripts/migrate.py --verify --backup
```

Do not modify the command or add additional flags.
````

Think of Claude as a robot on a narrow bridge with cliffs on both sides. Only one way forward is safe, so supply exact instructions and specific guardrails. The example does both: it gives the full command and explicitly forbids changing it or adding flags.